Claude Enterprise counts messages in chat and in voice mode as requests that store data under the organization's customer-managed encryption key (CMEK), the key kept in its key management service (KMS). They follow the rule for an unreachable key. If Anthropic can't reach it, for example during a KMS outage, those messages might still succeed for up to 1 hour, and afterward they fail until Anthropic can reach the key again.